**Why a gateway log shows a request repeated minus one beta value**

An operator of an LLM gateway may see a Claude Code request fail with a `400`, then arrive a second time with one `anthropic-beta` value missing, and notice that subsequent requests also lack it. This happens when the `400` named the value it refused and the value is among those Claude Code can drop on its own. There is a single resend. For most such values, developers need v2.1.314 or later. The mechanism is Claude Code's retry without a rejected beta value.